**When I update a Bundle's repository list in the Claude Tag API, what counts as "adding" an entry?**

An entry is added when it doesn't appear in the same list in a current read. The comparison is per list. A Bundle has `repositories`, the write access list, and `read_only_repositories`. A repository that a current read shows only under `read_only_repositories` is an added entry once you send it under `repositories`.

The definition matters because repository errors, such as `repository_not_available`, come from requests that contain an added entry. All of them have status `400`. To find out which of your entries are additions, read the Bundle's lists and compare them with what you sent. The API is a beta available to Claude Enterprise organizations only.